**Why do most Claude models show two different tool overhead numbers? Which one is mine?**

Your `tool_choice` setting decides. When a Claude API request provides at least one tool, the API adds a system prompt that enables tool use, and that prompt has one token count for `auto` or `none` and another for `any` or `tool`. The default is `{"type": "auto"}`, so a request that leaves the setting alone gets the first count.

For every model with both counts listed, the `any`/`tool` count is higher. The gap varies: Claude Sonnet 5 goes from 354 to 474 tokens, Claude Opus 4.6 from 497 to 589, and Claude Opus 4.7 from 675 to 804. Claude Opus 5.6, Opus 5.5, Sonnet 5.6 and Sonnet 5.5 have only an `auto`/`none` count listed.